With the Compliance API, a Claude Platform organization retrieves its audit and activity data. The credential matters here. A Console Admin API key, the kind that starts with `sk-ant-admin...` and that members with the admin role can provision, reaches only part of the Compliance API. Holding such a key therefore doesn't give access to everything that this API offers.